**Telemetry endpoint: stricter host name check**

The **Telemetry endpoint** setting on the Claude for Government Config page received a breaking change in release 2026.09.11.1. From that release, the setting began checking its host name more strictly at the moment of saving. An address that was already saved stays in place until the setting is next changed.